**Disclosure overlays in marketing-claims-review**

The marketing-claims-review skill belongs to the product-legal plugin in Anthropic's claude-for-legal GitHub repository. Besides sorting claims by type, it names four "disclosure overlays", meaning fact patterns that place marketing copy inside an additional disclosure regime. The four are testimonials or reviews, influencer content, "results may vary" or atypical results, and free trial, auto-renewal or negative option offers. Copy involving any one of them falls under that additional regime.